The `k12-lesson-plan-creation` skill in Anthropic's k12-teacher-skills repository covers the case where no Social Studies standard is found in the Learning Commons Knowledge Graph. Its instruction to Claude is "Do not halt generation." Claude is to align the lesson to the most relevant state-specific standard from training knowledge and add a brief note: "Standard lookup not available for [state/code]."